**Decision guide: which way to install the `create-mcp-app` skill**

The `create-mcp-app` skill lets an AI coding agent generate MCP Apps, which are interactive UI applications for the Model Context Protocol. Three installation routes exist.

**You work in Claude Code and want a direct install.** Use its plugin commands:

```
/plugin marketplace add modelcontextprotocol/ext-apps
/plugin install mcp-apps@modelcontextprotocol-ext-apps
```

**You use a different agent, or several.** The Vercel Skills CLI installs skills across different AI coding agents:

```bash
npx skills add modelcontextprotocol/ext-apps
```

**You prefer to place the files yourself.** Clone the ext-apps repository, then copy the folder `ext-apps/plugins/mcp-apps/skills/create-mcp-app` into your agent's skills directory:

```bash
git clone https://github.com/modelcontextprotocol/ext-apps.git
```

With Claude Code, the manual route involves a second choice, which is scope.

*Every project should have the skill.* Install it globally. The destination is `~/.claude/skills/` on macOS and Linux and `%USERPROFILE%\.claude\skills\` on Windows. On macOS/Linux:

```bash
cp -r ext-apps/plugins/mcp-apps/skills/create-mcp-app ~/.claude/skills/create-mcp-app
```

*Only one project should have the skill.* Copy it to `.claude/skills/` inside that project's directory. This macOS/Linux command creates the folder and then copies the skill:

```bash
mkdir -p .claude/skills && cp -r ext-apps/plugins/mcp-apps/skills/create-mcp-app .claude/skills/create-mcp-app
```

The two destinations look alike. The global one begins at the home directory (`~/`), and the single-project one is relative to the project.